# Decision guide: matching a concern about AI to a Claude Academy AI Fluency item

Each entry below pairs a common concern with the item in Claude Academy's AI Fluency collection that addresses it.

**You wonder what the pause before a reply means.** After you send a message, an AI appears to be "thinking" for a moment. The video "What happens when you talk to AI?" walks through what is going on under the hood.

**A polished answer makes you unsure how far to rely on it.** Choose "Can you trust what AI tells you?", which takes up answers that arrive confident, well-organized, and perhaps even cited.

**You have shared something personal.** People bring AI medical questions, money worries, and emails they are nervous to send. "What does AI know about me?" asks what the AI actually knows once it has such details.

**You suspect a specific failure.** Three explainers cover separate problems:
- "Why do AI models hallucinate?" gives the meaning researchers attach to hallucination, why it may occur, and tactics for spotting it.
- "What is sycophancy in AI models?" explains the term, says when sycophancy is more likely to show up, and offers tactics for steering AI towards truth.
- "Why does bias exist in AI models?" defines bias, says why it may occur, and offers tactics for noticing it in conversations.

**You want to tell others how AI contributed to your work.** "Writing an AI diligence statement" teaches you to produce disclosures of AI use that are transparent and specific.

**Your concern is a whole team.** "Building effective human-agent teams", which is in beta and is one of the collection's starting points, covers the benefits of going from single-player to multiplayer AI and how to get a team ready for the shift.